**Q: If my hook says no to a tool call, what happens next? Does the tool still run, and does Claude find out?**

The tool doesn't run, and Claude is told. In the Claude Agent SDK, hooks (callbacks at specific points in the agent loop) do more than observe: they can short-circuit the loop. When a `PreToolUse` hook, which fires before a tool executes, rejects a tool call, that call is prevented from executing.

Normally the SDK runs the requested tool and feeds its result back to Claude for the next decision. After a rejection, Claude receives the rejection message instead. This is how `PreToolUse` blocks dangerous commands, and the event is supported in both the Python and TypeScript SDKs.